# Code review: adding the `change_risk` classifier to Claude Approvals

A pull request proposes a custom classifier for Claude Approvals, which is in public beta on Team and Enterprise plans. A classifier puts a question about a code change to a Claude model, and approval rules read the answer.

```yaml
# .claude/classifiers/change_risk/def.yml
version: 1
description: "How risky is this change to ship?"
model: opus
prompt: |
  Rate how risky this change is to ship.
  high: it touches sign-in, billing or a data migration.
  medium: it changes behavior a user can see.
  low: anything else.
  When two ratings fit, pick the higher.
outputs:
  risk: { type: ordinal, values: [low, medium, high] }
```

**On `version` and `description`:** Both are right. `1` is the format's version, and the description says in a single line what is being asked.

**On `prompt`:** The question defines all three ratings, and the last line covers overlap. A billing change that users can also see fits `high` and `medium`, and the prompt says to pick the higher one.

**On `outputs`:** The single output, `risk`, lists `low`, `medium`, `high`, running from least to most. These are the answers that the model picks from.

**On `model` and cost:** `opus` means that an Opus model answers. Each run that calls a model is billed to the organization's usage credits. A run happens, for example, when a pull request opens ready for review and changes a file that the rule matches. A definition can also set `budget`, `inputs`, and `tools`, none of which appears here.

**On the rule:** The author plans to use the rating in `.claude/approvals.yml` with this condition:

```yaml
if: "repo/change_risk = low"
```

Comparing the classifier with a value is the correct form. The condition holds when the model's answer was `low`.